`min_tokens_to_init` and `min_tokens_between_updates` are two constructor thresholds of `InstantCompactingChatSession`, the Python demo class in the Claude Cookbook's instant compaction pattern. The first, 7,500 by default, triggers creation of the session memory (the conversation summary) when none exists and the current context reaches that size. The second, 2,000 by default, applies only once memory exists and is compared with the tokens added since the last update.

```python
def _should_init_memory(self) -> bool:
    return (
        self.session_memory is None
        and self.current_context_window_tokens >= self.min_tokens_to_init
    )

def _should_update_memory(self) -> bool:
    if self.session_memory is None:
        return False
    tokens_since = self.current_context_window_tokens - self.tokens_at_last_update
    return tokens_since >= self.min_tokens_between_updates
```